**What `document_index` 0, 1 and 2 can mean in a single response**

`document_index` gives the position of the cited document, and `document_title` gives its name, so together they separate the sources in a Claude API answer that cites several documents. One example response mixes three kinds:

| `document_index` | `document_title` | Document kind | Citation `type` |
| --- | --- | --- | --- |
| 0 | Example Document | Plain text | `char_location` |
| 1 | PDF Document | PDF | `page_location` |
| 2 | Custom Content Document | Custom content | `content_block_location` |

Each document is cited in the format that belongs to its own kind, within the same answer.